To stop plugin-provided MCP servers in Cowork (local mode) through Claude Code's managed settings, leave the `allowedMcpServers` list empty and set `allowManagedMcpServersOnly`. Don't count on this pairing to restrict connectors or Cowork's own built-in tools in Claude Desktop, because both fall outside its reach. Deliver the keys on the computer rather than as server-managed settings, and keep `requireCoworkFullVmSandbox` out of the Claude Desktop policy, since a value of `true` stops them from applying to Cowork.